Anthropic's Business Associate Agreement (BAA) is accepted in the Claude Console as part of HIPAA readiness on Claude Models on Google Cloud (Anthropic managed). On acceptance, Anthropic emails a record to the address entered during account setup. One additional recipient can be entered before you accept, provided it is in the same domain as the setup address. No second address is allowed when the setup address uses a public email provider. If any workspace has a customer-managed encryption key, the email might not be sent.